**`claude plugin validate --json` gave me exit 2 and completely empty stdout, so my parser crashed. Is my Claude Code plugin invalid?**

Exit `2` isn't a verdict on the plugin. It means the validator itself failed, for example on an unreadable path, and its message is `Unexpected error during validation: <reason>`. A plugin with a validation error exits `1` instead.

The empty output is expected. With `--json` (Claude Code v2.1.259 or later), the command writes nothing to stdout on exit `2`, and the error message goes to stderr. Have your script check the exit code before parsing, and read stderr for the reason.

```bash
claude plugin validate ./my-plugin --json
```